A sales-analytics dashboard written in Ruby has the ID of a file that Claude generated during a request. The developer wants a copy on the server's disk so the dashboard can offer it to the user.

The Claude Files API provides a download method for this. In the Anthropic Ruby SDK (version 1.64.0 or later, no beta header), `client.files.download` takes the file's ID, `.read` gets the contents from the result, and Ruby's `File.binwrite` writes them out:

```ruby
File.binwrite(path, client.files.download(file_id).read)
```

Here `file_id` is the ID of the file that Claude generated, and `path` is the local destination. The developer chooses `path` in application code instead of taking it from the file's own name.